Someone who wants Claude to look over their balances, transactions, budgets, net worth or debts between people, without giving Claude any way to move funds, is the user that one Claude marketplace connector is built for. That connector is Orla. It exposes books kept in the Orla service for two purposes only, reading and light bookkeeping, so recording and sorting entries is within its reach while moving money is not.